Launch day for a travel-itinerary builder goes well except for the smoke test. For weeks it ran against a user profile connected to the team's own Claude organization. Now it fails with 403 `linked_billing_required`, while real travel agencies are served normally.

The builder uses linked billing, the beta part of Claude Platform OAuth in which a connection ties a customer's Claude organization to one of the app's user profiles so that the customer pays for Claude API requests. This error goes to organizations that Anthropic has limited to billing customers. One of its causes is a user profile linked to the organization that owns the app. Such a link works only while the app's status is **Testing**, and this app has left that status.

The fix is to bill a customer's profile instead. Falling back to `bill_to: "self"` isn't possible, because the limited organization can't pay for requests itself.